To reach matter files, a legal pilot team commonly connects Claude to iManage or NetDocuments; for research, to Thomson Reuters; and for contracts, to Ironclad or DocuSign. Usually just one or two of the systems the team depends on most are connected at first, alongside the Microsoft 365 connector for Outlook, Teams, SharePoint and OneDrive. Two routes exist: individual Model Context Protocol (MCP) connectors installed a la carte, or access from within one of Anthropic's legal plugins. This starting set is described in Anthropic's Claude for legal adoption roadmap.